**Prompt review: a dashboard request for Claude Opus 5**

*Submitted prompt:*

```text
Create an analytics dashboard
```

*Author's note:* I want a rich dashboard with plenty of interactions.

*Reviewer's comments:*

That goal appears in your note but nowhere in the prompt. For current Claude models, work beyond what a task strictly requires should be requested explicitly and not left to inference. This version is more effective:

```text
Create an analytics dashboard. Include as many relevant features and interactions as possible. Go beyond the basics to create a fully-featured implementation.
```

Output format and constraints are missing too. Write as though briefing a brilliant new hire who has never seen how we work. Current Claude models respond well to explicit, specific instructions, and a more precise explanation gives a better result.

If the build has stages that must happen in a set order, or a set of steps where none can be skipped, put them in a numbered list or bullet points.

Before resubmitting, give the prompt to a colleague with minimal context on this project and ask them to carry it out. Where they would be confused, Claude will be confused.

Finally, read Anthropic's prompting guide for Claude Opus 5, since that is the target model. It describes how Opus 5 differs from prior Opus models in task scope and over-verification, response length and verbosity, written deliverable length, user-facing progress updates, subagent control and self-correction. Task scope is the entry closest to this request, because the prompt is about how much the model should build.